A network engineer's company limits which Claude organizations can be used from the office network by keeping a list of allowed organization IDs. She hears that IT will set up a company-wide Claude admin console tomorrow and wonders whether her list matters.

It does. That list is a tenant restriction, carried in the `anthropic-allowed-org-ids` header, and it must be updated before anyone starts setup of Claude centralized management, a beta on Enterprise plans. She adds the ID of the parent organization, which represents the company, and keeps the IDs already there. Without the parent ID, parent owners and admins on that network can't manage the parent console. The child organizations administered by the person starting setup also need to be on the list, or setup may fail. Timing counts because enrollment can complete as soon as setup starts and can't be undone.